During a reorganization, the owner of a company's Claude Enterprise organization wants staff to stop handing out access to their workspaces for a while. Teams already collaborating should be able to carry on.

The admin controls for sharing classic Claude projects do this. On Team and Enterprise plans, owners can turn off project sharing for the organization, and on Enterprise plans they can instead turn it off for specific roles. While sharing is off, users can't share projects with new users or groups, and people and groups already added keep their access.

There is a side effect to plan for. Turning off "Share projects" also turns off "Public projects". When "Public projects" goes off for the organization, existing public projects become private, and anyone who had access only because a project was public loses it. Those projects remain private if sharing is later turned back on.